Two engineers at a job-board company compare logs and disagree about their Claude API token allowance. The one whose ad-rewriting service has just blown through its workspace's per-minute token limit sees a small ceiling. The other, working where no workspace limit applies, sees a much larger one.

Both readings are right. `anthropic-ratelimit-tokens-limit`, `anthropic-ratelimit-tokens-remaining` and `anthropic-ratelimit-tokens-reset` report the most restrictive limit currently in effect. Once a workspace has exceeded its per-minute token limit, the three headers carry that workspace's per-minute token values. If workspace limits don't apply, they return the total tokens remaining, where total means input tokens plus output tokens.

Code reading `anthropic-ratelimit-tokens-*` therefore shouldn't label the value "organization total." To see input and output separately, it can read the `anthropic-ratelimit-input-tokens-*` and `anthropic-ratelimit-output-tokens-*` headers.